Agents, environments, vaults, memory, deployments and skills in Claude Managed Agents can all be declared as Terraform resources with the beta `anthropics/anthropic` provider. For types beyond this table, and for data sources, check the Terraform Registry.

| Object | Resource type |
| --- | --- |
| Agent | `anthropic_beta_agent` |
| Environment | `anthropic_beta_environment` |
| Vault | `anthropic_beta_vault` |
| Vault credential | `anthropic_beta_vault_credential` |
| Memory store | `anthropic_beta_memory_store` |
| Memory | `anthropic_beta_memory` |
| Deployment | `anthropic_beta_deployment` |
| Skill | `anthropic_skill` |